**Why an Admin API key cannot read a federation rule**

A script that holds only an Admin API key cannot fetch a workload identity federation rule by ID from the Claude API, since that kind of key is not accepted for the call. The credential that works is an OAuth access token whose scope is `org:admin`. This requirement belongs to `GET /v1/organizations/federation_rules/{federation_rule_id}`, the endpoint known as Get Federation Rule, so the script has to obtain such a token before making the request.